**Matching an MCP notification to its subscription**

To tell which `subscriptions/listen` subscription a notification came from, a Model Context Protocol (MCP) 2026-07-28 client looks in `params._meta` rather than at the top level of the JSON-RPC message. The following server message says that the prompt list changed, and its metadata ties it to the subscription `listen-1`:

```json
{"jsonrpc": "2.0", "method": "notifications/prompts/list_changed", "params": {"_meta": {"io.modelcontextprotocol/subscriptionId": "listen-1"}}}
```

The metadata key to read for that value is `io.modelcontextprotocol/subscriptionId`.